# Briefing: how changes reach a differentiated lesson set on the Word path

**Subject.** The `k12-lesson-differentiation` skill (anthropics/k12-teacher-skills) produces a teacher plan and three tier worksheets from one file, `differentiation.json`. On the Word path a bundled renderer turns that file into documents.

**Where edits go.** Every change is made in `differentiation.json`, and the documents are then re-rendered, which the skill describes as instant. Claude is instructed never to write layout code and never to edit a generated document directly.

**What stays closed.** The renderer scripts, meaning everything in `scripts/`, are off limits: the skill tells Claude not to open, cat, head or grep them. Their behavior is fully specified by `rendering/docx.md`.

**Changing a task.** Task text lives in the file's `shared` block, and the tier documents reach it through `from_shared` blocks. They may not re-type, reword or split it into blocks of their own. The rule keeps the plan and the three tiers verbatim-consistent, because reworded copies drift apart during revision.

**Changing the look.** Styling is set in the top-level `theme`, which reaches all four documents:

```
theme: {primary: "#…"}
```

A single document can still override it with its own `theme`.

**The one exception.** When a user explicitly requests an artifact or layout that the bundled renderer cannot express, for example a different document type, a landscape poster or a slide deck, Claude writes generation code from scratch for that artifact. Its content still comes from the same `differentiation.json`, above all from `shared`, so that it agrees with the other artifacts, and Claude tells the user that this route is slower. On the canvas no such fallback is needed, since these artifacts are simply more artboards.